`multiTabSessionPersistence` is the Zoom Cobrowse SDK setting that keeps a session going when the customer opens new tabs. The zoom-cobrowse-sdk skill, found in the partner-built Zoom plugin in anthropics/knowledge-work-plugins, gives it two fields. `enable: true` turns the feature on, and `stateCookieKey` is the cookie key (base64 encoded), set in the example to `'$$ZCB_SESSION$$'`.

```javascript
const settings = {
  multiTabSessionPersistence: {
    enable: true,
    stateCookieKey: '$$ZCB_SESSION$$'  // Cookie key (base64 encoded)
  }
};
```